**Am I right that the Email Campaigns - Automations.app plugin can pause a Poptin campaign that already exists, and restart it later?**

Yes. The skill for this is `control-poptin-campaign-delivery`, which performs four actions on an existing Poptin campaign: inspect, pause, resume, or delete. Its description on the Claude marketplace adds a safeguard, saying that it does so "without confusing the campaign's state or continuing delivery by accident." Creating or editing a draft is a different job, handled by another skill, `draft-poptin-campaign`. Both are among the plugin's 14 skills. Email Campaigns - Automations.app is instruction-only, so Poptin has to be connected separately.